**When does outcome evaluation start if a workflow run is open?**

*We define an outcome on our Managed Agents sessions. The agent started a workflow run, the run has gone idle, and no evaluation has begun. Shouldn't an idle run let evaluation go ahead?*

It doesn't. In Claude Managed Agents (beta), a session with a defined outcome starts no evaluation while a workflow run is open. A workflow run is the background execution of a program that the agent wrote to run many agents, and it counts as open until it ends. Whether it's running or idle makes no difference to this rule.

The point to watch is the turn in which the agent reads the run's result. That turn can start an evaluation.